A city's parks department is choosing how to host a field-reservation chatbot on `claude-sonnet-5-6`. The bot must accept new operator instructions mid-chat, such as a notice that a pitch is closed, without disturbing the prompt cache. An AWS contractor proposes `bedrock-runtime` with Converse.

That pairing won't work. The feature the bot needs is mid-conversation system messages, meaning `role` `"system"` entries appended to `messages`. On Amazon Bedrock's `bedrock-runtime` it is stable through InvokeModel only, and Converse does not support it. The contractor should call InvokeModel.

Other hosting choices remain open, since the feature is also stable on the Claude API, Amazon Bedrock, Claude Platform on AWS, Microsoft Foundry, and Claude Models on Google Cloud, whether Anthropic managed or Google managed.